# Claude Science after the desktop app

Claude Science began as a standalone desktop app. That app has closed, and Claude Science now lives inside Claude, where you turn it on and use it in the Claude desktop app or on claude.ai. It is in beta and needs a paid Claude plan. Some Team and Enterprise organizations can't get it yet, so a member of such an organization who can't find it should ask an Owner whether Claude Science is on for the organization.

## What carries over

Former users of the standalone app bring their work across themselves. Projects made in the Claude Science desktop app remain on the computer or server where the app was used. Claude shows them only after you add them at [claude.ai/move-claude-science](https://claude.ai/move-claude-science). When old projects are missing in Claude, check whether that step has been done.

Network settings need separate attention too. Whatever was configured in the Claude Science desktop app doesn't apply in Claude by itself, so a website or database that worked in the old app may need to be allowed again through Claude's own settings. On Pro, Max, and Ultra plans, those settings are in **Settings > Capabilities**. On Team and Enterprise plans, an Owner handles them.

Once the settings have been changed so that Claude can reach a site, ask Claude again. If the site is still out of reach, wait a few minutes, start a new chat, and repeat the request there.